The README of the Claude Code Base Action gives this example of authenticating with Workload Identity Federation. The job receives two permissions, `contents: read` and `id-token: write`. The step uses `anthropics/claude-code-base-action@beta` and passes three federation inputs next to `prompt`. The ID values shown are placeholders.

```yaml
permissions:
  contents: read
  id-token: write

steps:
  - name: Run Claude Code with workload identity federation
    uses: anthropics/claude-code-base-action@beta
    with:
      prompt: "Your prompt here"
      anthropic_federation_rule_id: fdrl_xxxxxxxxxxxx
      anthropic_organization_id: 00000000-0000-0000-0000-000000000000
      anthropic_service_account_id: svac_xxxxxxxxxxxx
```